Herogen, the autonomous software delivery agent at Delivery Hero, had a roadmap with three named items in the Claude customer story about the company. The first was coordinating changes across multiple connected services. The second was a Slack integration for human handoffs. The third was letting engineers call Herogen into existing pull requests, meaning proposed code changes that are already open for review. All three were described as planned work, not as shipped features.